**Q: Filing a ticket for our cloud admin. Minimum Google Cloud resources for Enterprise Frontier Safeguards?**

One thing is mandatory: your own storage bucket. Enterprise Frontier Safeguards (EFS), in beta on Claude Models on Google Cloud (Anthropic managed), can't be used without it. The second resource, a customer-managed encryption key for the workspace, is your choice. Leave it out and the workspace uses an Anthropic-managed key instead.

So the ticket must cover the bucket, which is created along with its own key, and should mention a separate workspace key only if you want to encrypt with a key of your own. Both are added on the Claude Console's Data retention page with **Organization** selected at the top.